A Ruby developer is writing an escape-room companion with two kinds of rules. "Speak as the lighthouse keeper" holds for the whole game, while "Offer stronger hints" should begin only when ten minutes remain. Both are currently pasted into the players' own messages.

The Messages API offers two homes for system instructions, and the start time decides between them. A rule that holds from the first turn, like the persona, belongs in the top-level `system` field, written `system_` in Ruby and `System` in C# and Go.

A rule that begins partway through, like the hints, goes into `messages` as an entry with `"role": "system"`, placed right after a user turn and left there in later requests. This mid-conversation system message works on supported models only, so the developer confirms that the chosen model is one of them.